A lawyer whose practice regularly includes plaintiff and defense work is asked to choose one as a default while setting up the litigation-legal plugin from anthropics/claude-for-legal, and the result is saved in the form `both [default plaintiff/defense]`. A lawyer with no strong default is saved as `varies`, and the question then comes up on every matter. One-sided practices are saved as `plaintiff` or `defense`. The cold-start-interview skill writes whichever applies into the practice profile (the plugin's CLAUDE.md) under `## Side`.